**Demoing risk detection this afternoon. Can I get results before then?**

*I want to show the team real output from our self-hosted Claude Managed Agents server, but the review seems to run once a day. Also, what will there be to show?*

Open the console on your server and click **Run check**. That starts a risk detection check now, without waiting for the daily run.

If the check turns something up, each finding has three parts you can walk through: what the agent did, the evidence, and a recommended fix. Keep in mind that checks are billed to your organization as calls to Claude Haiku 5.5 through your inference provider, and that checks skip very large sessions.